While tidying his inbox, a high school chemistry teacher finds an email from last winter: a former student had paid for Claude as a thank-you. He has been saving it for the summer, when he rewrites his lab worksheets, and assumes that it will wait.

The present is a Claude gift subscription, and it has a deadline. Previously purchased gifts expire 365 days after the purchase date. The count starts on the day the student bought the gift, whenever the teacher happens to open the email. If he is unsure of that date, he can ask the student, then redeem the gift on the web at claude.ai/gift/redeem before the 365 days are over. The student couldn't buy a replacement right now, because gift subscriptions are currently unavailable to purchase.